**Welcome memo: how our support console shows agent replies (Claude Managed Agents, Python SDK)**

You will be working on the console that displays answers from a Claude Managed Agents session, so here is the background on its streaming code.

The first version opened the session's event stream with no options. Operators saw an empty panel until the whole answer appeared at once. That is the default behavior: assistant text is delivered as a buffered `agent.message` event, and the platform emits it only after the model request that produced the text has finished. To draw the answer as it is being generated, we switched on live previews.

The switch belongs to the stream connection and is not a setting on the session. Each request that opens a stream has to include the `event_deltas[]` query parameter, one occurrence per event type to preview. With the beta client in Python:

```python
stream = client.beta.sessions.events.stream(
    session_id=session.id,
    event_deltas=["agent.message"],
)
```

Any new code path that opens its own connection must pass the argument again.

Treat the text that builds up from previews as temporary. It sits in a scratch buffer keyed by `(event_id, index)`, and when the buffered `agent.message` comes in, the console drops that buffer and displays the content of the message, which is the authoritative record. Our nightly reporting job reads the stream and skips previews entirely, and it still gets a complete and correct account of the conversation.

You do not have to write the reconciliation yourself. The Python, TypeScript and Go SDKs include an accumulator helper that does it. A team on any other SDK codes the same accumulate-and-reconcile steps by hand against the generated event types.